Connecting Claude Desktop on 3P to Microsoft Foundry takes the Azure AI Foundry resource name under both the API-key approach and in-app Entra ID sign-in, and either may add an optional base URL to send requests through a gateway. The remaining values differ. API-key setups enter the resource key and see no Entra ID fields. Entra ID setups see no API key field and enter a tenant ID, a client ID and a sign-in flow, which is left empty for device code (the default) or set to `browser` or `broker`. These fields are in the **Foundry credentials** card of the in-app configuration window.